Nadia prototypes a plant-disease identifier for a garden-center chain, and she has been borrowing a credential from whichever teammate has one handy. She would like her test calls to count as hers and to carry the access that she already has in the organization.

A personal key fits. Since August 27, 2026, the Claude Console has let users create personal keys. A personal key is an API key that acts as the user who created it, with that user's permissions. Nadia creates one in the Claude Console and uses it in her prototype.

The key is tied to her membership: it stops working when she leaves the organization. If the plant identifier must keep running after she moves on, a service account key, introduced the same day, acts as a service account instead of as her.